Three cloud platforms each have an encryption option named in Anthropic's November 23, 2026 enterprise guide to securing coding agents. Amazon Bedrock offers customer-managed keys in AWS KMS, Google Cloud offers CMEK, and Microsoft Foundry has its Hosted on Azure option. BAA coverage depends on two conditions: an Enterprise plan and an applied HIPAA configuration. With both met, it reaches the desktop app's Code tab in local mode and the CLI of Claude Code.